An engineer at a property-management company is wiring up a pipeline that pushes maintenance-triage agent definitions to the Claude API. His first idea is to paste an API key from a different workspace into the repository's secrets.

Two things should change. For `ant apply` in CI (the `ant` CLI command that creates and updates resources from files, version 1.30.0 or later), the recommended authentication is Workload Identity Federation rather than a stored API key. In GitHub Actions, the job fetches an identity token at run time, and a federation rule and service account govern the token exchange.

The identity must also reach the right place. The lockfile `claude-lock.json` records the organization and workspace where the resources live, and `ant apply` refuses credentials that resolve to any other organization or workspace. He should read those values in the lockfile and federate as an identity that reaches them.